**Q: My `~/.gitconfig` has a token in `http.extraHeader`. With the read block on in Claude Code, is it hidden from sandboxed commands?**

Not by default. The `permissions.blockReadsOutsideWorkingDirectories` block denies sandboxed commands access to your home directory, but Claude Code deliberately re-opens global git configuration files, `~/.gitconfig` among them, so that `git` keeps your identity and settings. A secret stored in one of those files is readable along with everything else in it.

To close it, add the file's path to `sandbox.filesystem.denyRead`. Whenever a `denyRead` entry covers a file, it wins over the re-open. The same fix applies to any other re-opened file with a secret, such as one pulled in through `[include]`.